**Parsing in two steps: locate the block, then look inside**

A parser for advisor output has to serve readable guidance, encrypted guidance and failed calls alike. With the Claude API's beta advisor tool, all three arrive under one block type for every advisor model, so branching on that type sends them down the same path. The first step selects `advisor_tool_result` blocks, and the second picks a field from the type of the nested `content`. In Python:

```python
FIELD = {
    "advisor_result": "text",                        # read it
    "advisor_redacted_result": "encrypted_content",  # keep it for replay
    "advisor_tool_result_error": "error_code",       # inspect it
}

results = [b for b in response.content if b.type == "advisor_tool_result"]
for result in results:
    kind = result.content.type
    value = getattr(result.content, FIELD[kind])
```